Claude Buddy is an app that the m5-onboard skill, from Anthropic's cwc-makers plugin, installs on a Cardputer, and it connects to Claude Desktop over BLE (Bluetooth Low Energy). The first time only, open Claude Desktop and choose Help → Troubleshooting → Enable Developer Tools; this setting persists across launches. Then choose Developer menu → Hardware Buddy → Connect. The link to Claude.app is local, so BLE works regardless of the device's WiFi state.